A corporate development associate spends his afternoons shuttling numbers: he pulls figures from data providers, pastes them into a spreadsheet model, then retypes the results into slides. Each handoff means reopening a tool and reorienting himself.

Anthropic's Cowork update for finance targets that pattern. Claude can now move between Excel and PowerPoint without losing context, so retrieving data, updating models and building deliverables become a single continuous task. Anthropic's reasoning is that finance work lives in many places: "A deal memo pulls from a model, a model pulls from data, and data feeds back into a presentation." According to Anthropic, an end-to-end workflow, from research across market data providers through updating a model to building the deck, can now happen in a single session, without switching tools or losing context. The Excel and PowerPoint capability was released in research preview.